**So here's my plan: start with a Webhook Only app in Zoom, get notified when things happen, then hit the API for details. Any problem?**

The second half won't work, because a Zoom Webhook Only app receives events and makes no API calls. The App Types reference in the partner-built Zoom plugin for Claude advises using that type only when events are all you need. To receive events and also call APIs, it says to add webhooks to a General App, the modular Zoom Marketplace type, or to a Server-to-Server OAuth app, the type for backend automation without user authorization. Either of those covers both halves of your plan.